# Worked example: out-of-order MCP webhooks and the cursor

Consider a client subscribed to `incident.created` through the webhook mode of SEP-3415, the MCP Events Extension (created 2026-10-05, status Final). The server POSTs every event to the callback URL as `application/json`, with `eventId`, `name`, `timestamp`, `data` and `cursor` in the body. Two incidents occur, A at upstream position 1 and B at position 2.

1. The POST for A receives a `503`. The server schedules a retry with exponential backoff.
2. Retries are independent per event, so B can go out while A waits, and the endpoint accepts B first. A consumer that needs the original order sorts on `timestamp`.
3. B's payload does not contain `cursor_2`. The server tracks the position and acknowledgement status of in-flight events for this subscription, and it holds back `cursor_2` while A is neither acknowledged nor given up on.
4. The endpoint forwards B with its `cursor` and `eventId`. It MUST pass both on, because resuming after a resubscribe relies on the client having stored the cursor.
5. A's retry arrives under its original `webhook-id`. Had an earlier attempt already been accepted, that header would let the receiver discard the copy.

Suppose the server restarts between steps 4 and 5. Its tracking state was in memory and TTL-scoped, so it is gone until the client refreshes. The client supplies the cursor it received most recently. That value is a watermark: everything at or before it was acknowledged or abandoned. It therefore cannot lie past the unfinished event A, even though B arrived first. The client needs no cursor comparison and persists each value as it comes.

For an event type that does not support replay, the server MAY send `cursor: null`, and the client then has no recovery point to persist.